**Q: How many tools does Webex for Claude expose, and is there a naming pattern?**

The Webex Suite MCP, which appears in the Claude marketplace as Webex for Claude, lists 21 tools, and they split into two groups by prefix. Five start with `vidcast-` and deal with Vidcast videos, for example `vidcast-search-videos` and `vidcast-list-my-videos`. The other sixteen start with `webex-`, for example `webex-list-meetings`, `webex-search-messages`, `webex-share-file` and `webex-manage-webhook`. After the prefix, each name continues with a verb: get, list, search, manage, download, share or upload. The `webex-` names refer to meetings, recordings, transcripts, messages, spaces, membership, files and webhooks.